# Allowed and Forbidden Claims in Claude for Manufacturing Skills

Skills in the Claude for Manufacturing plugin are markdown that shapes how Claude works. They are not a running process, so the plugin cannot schedule itself. Its scheduling document warns that pretending it can is how a plant comes to believe in a report that nothing is producing, and it sets rules for what a skill may say. Chain 3 below is the chain that produces the morning production report.

| Statement | Status | Reason |
|---|---|---|
| The run is safe to execute unattended | Allowed | It concerns the run, not a schedule |
| "Chain 3 runs this overnight" | Allowed | It describes the design |
| "I have scheduled the morning report" | Forbidden | It would be false |
| "Updated the Operations Command Center" | Conditional | Only when the publish call returned a URL in that same run, per `live-dashboard.md` |
| "the dashboard will update every morning" | Forbidden | Nothing in the plugin makes that happen |
| A scheduled run happened | Forbidden | A skill may not report this |
| A scheduled run published something | Forbidden | Only that run's own tool results can say so |

The word "overnight" is permitted because it is the intended cadence and shapes correct behavior: the production-day boundary, the freshness banner and the fallback date range.

Behind the last row is an open question. No scheduled run has been observed publishing or updating an artifact, so it remains unverified whether a scheduled, unattended session can publish at all. For that reason the plugin's pulse looks for the publish tools every time it runs. When it does not find them, it shows the page in the conversation and says that the dashboard was not updated.